A property-management app uses Claude Sonnet 5.6 to sort tenant messages into plumbing, electrical, noise and billing queues. The job is simple, but the model reasons about many messages before labeling them. The developer is about to paste in a generic instruction to think less that she used with another model.

On Claude Sonnet 5.6 the steps have a recommended order. The first is to try `low` effort. The `effort` parameter guides how deeply Claude thinks, and with adaptive thinking, where Claude decides how much reasoning a request needs, higher effort levels bring more reasoning.

If `low` effort still leaves more thinking than the sorting job warrants, the second step is a prompt. The one to add is the prompt for reducing thinking that was tested on Claude Sonnet 5.6 itself, since the better control for thinking differs between models.